Kenji runs a small robotics shop and keeps a workstation on around the clock so that Claude Code stays reachable remotely. One morning its terminal shows a warning, and he needs to know how urgent it is.

```text
Remote Control could not renew this computer's connection: claude.ai did not accept the sign-in it uses. Run `claude /login` to sign in again. The connection keeps working for about 26 hours; if it still cannot sign in then, it stops.
```

This warning appears in the terminal running `claude remote-control`, Claude Code's Remote Control server. It means the server can't use his claude.ai login to renew its connection's credential before that credential expires. The last sentence gives the urgency: it says how long the current credential still works, or that it has already expired. Kenji's says about 26 hours, which is his window for signing in again.